**When a presenter flips to another window, or the shared picture changes size, how does my Zoom Video SDK for Web app find out?**

Each case has its own client event. `share-content-change` fires when the sharer switches window or tab, and its payload is `{ userId }`. `share-content-dimension-change` fires when the share resolution changes, with the payload `{ width, height, type }`.

```javascript
client.on('share-content-change', (payload) => {
  console.log('Share content changed for user:', payload.userId);
});

client.on('share-content-dimension-change', (payload) => {
  console.log('Share dimension:', payload.width, 'x', payload.height);
});
```

In the partner-built Zoom plugin's screen-share guide, a comment in the dimension handler marks it as the place to resize the container if needed.